# Memo to the Product Lead: Measuring What Our History Truncation Costs

You asked whether dropping old turns from long chats is hurting answers now that we call Claude Mythos 5.2 through the Claude API. It could be. Claude Mythos 5.2 has preserved thinking, which ties each block of the model's reasoning to the conversation that came before it, and truncation invalidates the blocks that follow the edit. We propose to measure the effect with Arm 2 of the three-arm protocol, the middle of three conditions (current harness, current harness with `drop_block`, fixed harness with `drop_block`).

**What we will touch.** The chat harness stays exactly as shipped. We set `drop_block`, the option that discards invalidated reasoning instead of failing the request, in the eval runner's configuration only. Production code does not receive it. For each response the runner stores `input_transformations`, the record of what the API dropped.

**How that answers your question.** We join those per-response records to every conversation's eval score and token usage. That separates the conversations that lost reasoning from the ones that kept it, and tells us two things: whether the first group scored lower or consumed more tokens, and by what margin. Losses are counted as distinct blocks per conversation, because one stale block fails again on every later request that replays it.

**What you will receive.** Once the fixed harness has also been run, each traffic class (for us, short help chats and long troubleshooting sessions) gets its own side-by-side view: the scores of the three arms, the token usage, and the two drop counts.